**Moved my coding agent to Claude Fable 5.1 and it batches fewer reads. Did I break something?**

So I swapped the model in my Claude API harness (bash plus a text editor), and on long runs I'm seeing more single calls than before. Odd, right?

**Answer:** That matches known behavior. Claude Fable 5.1 may issue fewer parallel tool calls (several tool calls in one response) than earlier models. The difference shows most in long agent loops where the next reads are only implied, such as custom coding agents, bash and text editor harnesses, and computer use. Standard function calling is unaffected. The remedy is a prompting change: add an instruction telling the model to batch independent tool calls.